**The recommended engagement survey prompt for Claude Cowork**

The recommended prompt for analyzing an engagement survey in Claude Cowork reads:

```
Theme the open-text survey responses, segment by team and tenure where the data allows, and separate loud-minority comments from broad signal. Output a one-page People brief: the top three themes, two or three supporting quotes per theme, and a draft 30-day action plan for each. Never attribute a quote to an individual.
```

Run it with Claude pointed at the working folder that holds the survey export and org roster.